**Will the Admin API show me groups that come from our identity provider, or just the ones we made by hand in Claude Enterprise? My key has `read:members`.**

Both kinds are returned, but the scope to check is a different one. `GET /v1/organizations/rbac_groups` lists your enterprise's groups, the identity-provider-managed (`scim`) ones included, and it calls for `read:rbac_groups`. A key with the read-only `read:org_audit` scope can call it as well. The Python SDK places the method under the beta namespace:

```python
client = anthropic.Anthropic()

groups = client.beta.organization.rbac_groups.list(limit=20)

for group in groups:
    print(f"{group.id}: {group.name} ({group.source_type})")
```

Group endpoints exist only for Claude Enterprise organizations and are not available to Claude Console ones.